`query()`, `startup()` and `prewarm()` were changed in version 0.3.349 of the Claude Agent SDK for TypeScript to copy the options that a session is sent. The copied options include `mcpServers`, `agents`, settings and tool lists. Because the session works from a copy, later changes that the app makes to those objects are not sent to it.